**The Remote Control dropdown in Claude Desktop has always said Off and I never touched it, so new sessions can't connect, right?**

They still can. When the dropdown or the **Connect new sessions to Remote Control** switch shows **Off** or **Only start new sessions** and you have never changed either control, Desktop has no saved choice. It follows `remoteControlAtStartup` from your user or managed settings to decide whether new Code sessions appear on your other devices. To keep them from connecting, put this in `~/.claude/settings.json`:

```json
{
  "remoteControlAtStartup": false
}
```

That also stops terminal sessions from connecting automatically. Where managed settings set the key to `true`, use a different key in the same file:

```json
{
  "disableRemoteControl": true
}
```

With `disableRemoteControl`, an already connected session can stay connected until you turn Remote Control off for it.